**Fewer round trips when listing plugin data**

Twenty rows come back per page unless you ask for more, with the newest items at the top. To cut the number of calls to the Claude Enterprise Plugins API, raise the page size as far as the resource permits: 1,000 for plugin versions and marketplaces, but only 100 for plugins, installation settings, and shares. The parameter is `limit`, and the smallest value it accepts is 1.

```
GET /v1/organizations/plugins?limit=100
GET /v1/organizations/plugins/{plugin_id}/versions?limit=1000
```